# Planning memo: adding session and Security posture calls to our Compliance API exporter

**Proposal.** Our exporter will start calling the Compliance API's session endpoints and its Security posture endpoint. Local sessions run on users' machines, and remote sessions run in the cloud. This memo lists the limits the new calls meet.

**The budget we already use.** Anthropic allows 600 requests per minute per parent organization. Each 1-minute window counts requests to every `/v1/compliance/*` endpoint from every key under the parent, meaning Compliance Access Keys and the Admin API keys of all linked organizations. The new calls therefore compete with our current traffic and with other teams' jobs. (A standalone Claude Console organization has no parent. It holds the 600-request budget itself, split among its Admin API keys.)

**Extra limits, each kept per parent organization.** Exhausting any of them returns a 429.

| New call | Additional limit |
| --- | --- |
| Remote session endpoints | A second request budget |
| Remote session list with `order_by=updated_at` | A lower limit for that order |
| Security posture | A lower limit of its own |

**Effect on our throttle.** The exporter paces itself from `anthropic-ratelimit-requests-limit`, `anthropic-ratelimit-requests-remaining` and `anthropic-ratelimit-requests-reset`, which responses carry once the key authenticates. They give the per-minute budget, the amount left in the window, and the time the full budget is restored. For Security posture and the `order_by=updated_at` list, the values can describe that request's own limit, so we should track those readings apart from the shared-budget gauge.

**A 429 to keep out of the rate-limit count.** On a very large session, the local session messages endpoint might answer with "Server busy reading large transcripts". It has status 429, but it is neither a rate limit nor a limit on our organization, and it is no evidence that we overspent the budget.